# `/login` doesn't clear "401 Invalid authentication credentials"

Signing in with `/login` leaves Claude Code's `401 Invalid authentication credentials` error in place when an API key outranks the login. The sign is an `API key` row in `/status` with no marking that it's not in use. One remedy is rotating the key in the Claude Console. The other is returning to the subscription with `unset ANTHROPIC_API_KEY`, or `Remove-Item Env:ANTHROPIC_API_KEY` for PowerShell users. The credential in control here is the approved `ANTHROPIC_API_KEY`.